The Fast Decision Tree at the end of the RTMS 5-Minute Preflight Runbook, in the partner-built Zoom plugin of anthropics/knowledge-work-plugins, maps Zoom RTMS symptoms to likely causes. For "No media at all", it points to a lifecycle event that was not received or to a wrong webhook route. For "Duplicate streams", it points to a delayed webhook response or to the absence of an active-session guard.